Per-request material in a commerce-agents shopping or merchant agent needs a home outside the cached system text and tool list. The reference agents render it once each turn with the role's `build_dynamic_context(...)`, with the clock shown to the hour by `context_clock`. They wrap the result as a system-role message using `context_message(...)`, and the turn loop adds it to `messages` behind the user's message and leaves it in place. The commerce-prompt-caching skill calls this the context message; on a model before 5.5 the text travels as a second system block instead.